Payload-building and response-parsing logic can be left alone during a port, while the connection layer needs three edits. Point the client at a different base URL, swap in a different way of authenticating, and attach a workspace header to inference and resource requests:

```
Base URL: aws-external-anthropic.{region}.api.aws
Path:     /v1/{endpoint}
Header:   anthropic-workspace-id
```

The shapes survive because the destination, Claude Platform on AWS, serves the same Claude API that first-party integrations were written for, although some of its platform features differ.